Feedback that Claude drafted in Claude Code and that you never sent wasn't erased when Claude-drafted feedback was removed on December 7, 2026. It can still disappear, though: automatic cleanup may delete a draft 30 days after its last save, or earlier when `cleanupPeriodDays` is set to a shorter period. Until then, each draft is a JSON file you can find in `~/.claude/feedback/drafts/`.